A UX designer at a meal delivery service wants a small banner that tells customers who has arrived to help them, and that disappears when the helper drops off. Her developer finds two matching events in the Cobrowse SDK API reference of the partner-built Zoom plugin for Claude:

```javascript
cobrowse.on('agentJoined', (agent) => {
  // agent.name - Agent display name
  // agent.userId - Agent user ID
});

cobrowse.on('agentLeft', (agent) => {
  // Agent disconnected
});
```

In the Zoom Cobrowse SDK, `agentJoined` passes an agent object in which `agent.name` is the agent's display name and `agent.userId` is the agent's user ID. The banner text uses `agent.name`. The `agentLeft` event passes an agent object when the agent has disconnected, so its callback is the place to hide the banner.